# Onboarding memo: our TypeScript browser agent has no tool runner

New teammates often search this service for the SDK tool runner and find none. The beta browser toolset in Anthropic's TypeScript SDK allows a hand-written loop, and ours follows the documented shape. `MyBrowser` is our driver (the class that operates the browser), `backend` is our automation wrapper, `urlPolicy` is the check applied to `navigate`, and `client` and `messages` are the SDK client and the conversation history.

```typescript
const browser = new MyBrowser(backend, { urlPolicy });
try {
  const response = await client.beta.messages.create({
    model: "claude-opus-5-6",
    max_tokens: 1024,
    tools: [browser.toJSON()],
    messages
  });
  const calls = response.content.filter(
    (block): block is Anthropic.Beta.BetaToolUseBlock =>
      block.type === "tool_use" && block.toolset_name === browser.toolsetName
  );
  // answer each call in order with browser.toolResult(call)
} finally {
  await browser.close();
}
```

Keep these points intact when you edit it:

- **`tools` receives `browser.toJSON()`.** Python code passes the bare `browser` and answers with `tool_result`; TypeScript answers with `toolResult`.
- **Two spellings meet in the filter.** The block's field is `toolset_name`, the driver's property is `toolsetName` (`toolset_name` in Python). Matching them selects the calls this driver owns.
- **The policy enters through the constructor options,** and `await browser.close()` lives in `finally`. Python does the same with `url_policy=url_policy` and a `with` block.
- **Calls after a failure are answered, not run:**

```typescript
const NOT_EXECUTED = "Not executed: an earlier action in this turn failed.";

results.push({
  type: "tool_result",
  tool_use_id: call.id,
  toolset_name: call.toolset_name,
  content: NOT_EXECUTED,
  is_error: true
});
```

In that last snippet, `call` is the skipped `tool_use` block and `results` is the array of `tool_result` blocks for the turn.